An unresolved `{{key}}` template fails silently in the Claude Office add-in. These templates appear in the `url` and `headers` values of an `mcp_servers` entry, and when one has no value, because of a typo or because the key was never set anywhere, the add-in skips that connector and shows no error. The claude-for-msft-365-install bootstrap guide advises checking a connector's templates first whenever that connector is missing.